**Q: I get that the Claude Code engine uses my SSH login when I connect from Claude Desktop on 3P. But what about the stuff it launches, like shell commands and MCP servers? Do those get some separate account?**

They start under the same account. In an SSH remote session in Claude Desktop on third-party (3P), version 1.40609.0 or later, the engine runs on the remote host. On a Linux or macOS host, the shell commands and MCP servers that it starts there also start as the SSH user. That is the reason to review the SSH user's rights on the host, including `sudo` rules. Commands, hooks, and local MCP servers that run on the host may also be able to use AWS, Azure, or Google credentials that are already there.